**`pending_share_created` and `pending_share_revoked`**

`pending_share_created` is an activity type in Anthropic's Compliance API feed (`GET /v1/compliance/activities`). It records that a pending share of a project or skill was created for an email address that is not yet an organization member. Its counterpart, `pending_share_revoked`, records that a pending share of a project or skill was revoked before the invitee joined the organization. Both work as `activity_types[]` filter values.